Downloading the Claude Desktop App is the first requirement for running 10x single cell genomics analysis through Claude. The reason lies in how the feature is built: it relies on local connectors, which Claude uses by way of a desktop extension. The 10x Genomics integration is such an extension, and users find and install it from inside that app.